**Could someone share actual prompt wording for cited field extraction?**

*First week with Claude. I understand the idea of citations, but I don't know what to type so that each value gets its own.*

Send a document block with `"citations": {"enabled": True}` in a Messages API request (to `claude-opus-5-6`, for instance), followed by a text block holding the instruction. For a plain text document reading "The grass is green. The sky is blue.", this wording asks for two fields:

```text
Extract these fields from the document: grass_color, sky_color.
Answer with one line per field in the form "field: value", and cite the document for each line. After the colon, write only the value, with no explanation or quotation.
```

Swap in your own field names. The prompt fixes the line format, requests a citation for every line, and keeps commentary out of the values. Your code then parses the lines.